**Q: To keep my conversation history tidy, I strip anything that looks like metadata from Claude's replies before the next request. The MCP tool listing seems safe to drop. Right?**

Keep it. When a beta Messages API response (`POST /v1/messages`) includes an `mcp_tool_listing` block, send the assistant message back unchanged, with that block still in it. The block holds the tool listing that the server fetched from an MCP (Model Context Protocol) server while producing the response. Returning it lets later requests use that listing instead of asking the MCP server again. In practice, add the assistant message to your `messages` array as you received it, rather than rebuilding it from only the blocks that you display to users.